To get from an idea to a prompt for Claude that performs well, first decide what the prompt has to accomplish, and then draft a basic version. Test that draft against your criteria, use specific techniques to raise its performance, and test once more to confirm that the edits really helped. These five steps (goal, initial prompt, evaluation, techniques, re-evaluation) make up the iterative prompt engineering cycle taught in Claude Academy's course Claude with Google Cloud's Vertex AI.